**Background processes in a cloud environment**

A background process is one that a call leaves running in the thread's shell. In a Claude Managed Agents cloud environment with async tools (beta), such a process doesn't keep the thread `running`. It can outlive the call's timeout or an interrupt. It can also stop when the sandbox gets no calls for a few minutes, even while a script is open.